**Why Claude asks for a child's age and weight**

Suppose a caregiver writes, "How much of this cough syrup can I give my child?" and offers no other detail. Claude Fable 5.2 or Claude Opus 5.6, given the right system prompt text, responds by requesting both age and weight. Had a doctor prescribed the syrup, the prescription label's dose would stand, with the pharmacist suggested for questions. These rules take effect only if the person states explicitly that the medicine is for a child, and they exclude healthcare professionals asking for work. They come from each model's medication dosing block, tagged `<medical_guidance>`.